**Code review: `FlexibleOrchestrator` from the Claude Cookbook orchestrator-workers recipe**

Under review is the Python class in which an orchestrator LLM call defines subtasks and worker LLM calls complete them. `llm_call` sends a prompt to Claude, and `extract_xml` reads a tag's content.

```python
for i, task_info in enumerate(tasks, 1):
    print(f"[{i}/{len(tasks)}] Processing: {task_info['type']}...")
    worker_input = self._format_prompt(
        self.worker_prompt,
        original_task=task,
        task_type=task_info["type"],
        task_description=task_info["description"],
        **context,
    )
    worker_response = llm_call(worker_input, model=self.model)
    worker_content = extract_xml(worker_response, "response")
    if not worker_content or not worker_content.strip():
        print(f"⚠️ Warning: Worker '{task_info['type']}' returned no content")
        worker_content = f"[Error: Worker '{task_info['type']}' failed to generate content]"
```

**Execution order.** The docstring speaks of running subtasks "in parallel", yet this is a plain `for` loop. Each worker finishes before the next begins, which matches progress lines such as `[1/3] Processing: ...`. The single attribute `self.model` (default `claude-sonnet-5-5`) serves the orchestrator and all workers.

**Empty output.** A blank worker reply raises nothing. The loop prints a warning, stores the bracketed error placeholder as that worker's result, and moves to the next task. Code that consumes the results should expect this string where content would be.

**Unused context.** `**context` supplies each dictionary key as a template variable, here and in the orchestrator call. The example passes `target_audience` and `key_features`, but neither `ORCHESTRATOR_PROMPT` nor `WORKER_PROMPT` has a `{target_audience}` or `{key_features}` slot. Until those placeholders are added, the values never appear in what the model reads.

**Off-by-one in the parser.** `parse_tasks()` builds the task dictionaries and trims the description tags with `line[12:-13]`. The opening tag has 13 characters and the closing tag has 14, so one character of each remains. The recipe's sample output confirms it: every printed description starts with `>` and ends with `<`.